A manufacturing data analyst is handed the record of a CAD exploration run and needs to know what each row holds before she reads it.

That record is the variant manifest built by the design-space-explore skill in Anthropic's Claude for Manufacturing plugin. It has one row per variant, generated or not, with these fields:

- `variant_id` is stable and traceable to its parameter set.
- `parameter_values` has one entry per parameter in `parameters_varied`.
- `status` is one of `generated`, `regeneration_failed`, `skipped` or `hand_authored`.
- `properties` holds whatever the model could compute.
- `source_ref` lets every downstream score be traced back to the run.

Because failed and skipped variants get rows too, she should read `status` on each row instead of assuming that every entry has a finished model behind it. The format follows the plugin's `variant-manifest.md` contract.